A security reviewer at a freight-tracking startup must approve every new third-party host that the web dashboard loads from. When a teammate proposes a "Log in with Claude" option, she starts drafting a request to allow an Anthropic image host so that the logo will display.

The request is unnecessary. The Claude button for Claude Platform OAuth (beta) is an `<a>` element with the `claude-button` class, placed wherever the button should appear. Its logo is inline SVG inside that element, so showing the button requires no Anthropic host in the page's Content Security Policy. The structure, with the logo's path data replaced by a comment, is:

```html
<a class="claude-button" href="/auth/claude">
  <svg xmlns="http://www.w3.org/2000/svg" viewBox="0 0 24 24" width="20" height="20" aria-hidden="true">
    <!-- Claude logo path -->
  </svg>
  Log in with Claude
</a>
```

The `href` points to the dashboard's own back-end route that starts the sign-in.